**Finding bash output in a Claude Messages API response**

Output from the `bash_code_execution` server tool reaches the client as `stdout` and `stderr` strings plus a `return_code` number. File identifiers come along in an array named `content`, whose `bash_code_execution_output` entries each give a `file_id`. Together these form a `bash_code_execution_result`. When the tool reports an error, a `bash_code_execution_tool_result_error` appears in that position. Either object is wrapped, alongside a `tool_use_id`, in the Claude Messages API block typed `bash_code_execution_tool_result`.